**We deploy Claude Tag Bundle repo lists from CI on every merge. Is it safe to assume the live lists match our last deploy until the next one?**

It isn't. A Bundle gives Claude GitHub access wherever it's attached in Slack, and its write access and read-only lists can't be locked. Someone can edit them in claude.ai after your pipeline runs, even if you limit manual changes, and the later change wins.

To see the current state, read it through the Claude Tag API (beta, Claude Enterprise organizations only). In Python:

```python
client = anthropic.Anthropic()

result = client.beta.organization.claude_tag.bundles.repositories.retrieve(
    "capp_011CZkZjLP1cWxj5EtMmdgbq"
)

for repository in result.repositories:
    print(repository)
```

Overriding goes the other way too: your next update removes every repository missing from a list that you send, including one added in claude.ai after you read the list.